**Sprint plan: a model upgrade and a thinking check in one week**

This plan is for a Go service on the Claude Messages API. Both tickets use the `claude-api` skill, which ships with Claude Code.

**Ticket 1: move to the newest Opus model and revisit effort**

The model change and the effort setting (`output_config.effort`) do not need separate prompts. One `migrate` request can ask for both:

```text
/claude-api migrate this code base to the latest Claude Opus model and re-tune effort
```

**Ticket 2: confirm that our history handling keeps `thinking` blocks valid**

Under preserved thinking, a `thinking` block is good only as long as nothing ahead of it has changed: not the `system` prompt, not the `tools`, and not the earlier messages. Our service shortens old messages in long chats, so it is a candidate. Open the repository where requests are constructed and enter:

```text
/claude-api preserved-thinking-migration
```

Notes for whoever takes the ticket:

- Expect five steps, in the order Scope, Find, Measure, Fix, Report.
- Someone has to be available to approve spending. The test requests and replays go to the Messages API as real calls at the model's normal rates, and the skill names the cost and asks for approval first.
- Our repository already contains an eval. For projects that have one, the skill also shows how scores and token usage differ when `thinking` blocks are dropped and when they are not. Attach that comparison to the ticket.